Plotly Cloud is a plugin listed in the Claude marketplace, at claude.com/marketplace/plugins/plotly-cloud. Its purpose is building Plotly Dash apps and deploying them to Plotly Cloud from a conversation with Claude. The plugin shares its name with the deployment destination: Plotly Cloud is both the title of the listing and the place where the Dash apps end up. The listing describes these apps as interactive data apps.